**The stream closed with no errors, so my app marks the Claude response as done. Is a clean close enough?**

Add one more check: handle the `stop_reason` value once the Messages API stream completes. In the opening `message_start` event, `stop_reason` is `null`. The actual value shows up near the end, in the `message_delta` event just before `message_stop`. A shortened example:

```sse
event: message_delta
data: {"type":"message_delta","delta":{"stop_reason":"end_turn","stop_sequence":null}}

event: message_stop
data: {"type":"message_stop"}
```

Here the reason is `end_turn`, but it isn't the only possible value, and your application should handle each one. For example, on a request that enables the Resumable Messages beta, a stream that reaches `max_tokens` also ends with a stop reason, and it can be resumed if `message_delta` has a resumption token.